**Streaming inside an agent loop**

Streaming, the Claude API's delivery of a reply as it is generated, can save real time in an agent loop as well as perceived time. The tool calls in a reply arrive one after another, and each finishes streaming before the reply itself does. The loop can therefore start a tool as soon as its call has arrived. Starting tools early is recommended when replies carry several tool calls.